**`ContentMode` isn't a property of `AnthropicClient`?**

*I tried setting it directly in the initializer, `new() { ContentMode = ... }`. Where does it belong?*

It sits two levels down. In the Anthropic C# SDK, content recording in OpenTelemetry traces is configured on the client at `OpenTelemetry`, then `Traces`, then `ContentMode`. Each level gets its own `new() { ... }`:

```csharp
using Anthropic;
using Anthropic.Core;   // OpenTelemetryContentMode

AnthropicClient client = new()
{
    OpenTelemetry = new() { Traces = new() { ContentMode = OpenTelemetryContentMode.Content } },
};
```

The value `OpenTelemetryContentMode.Content` makes this client record content. The `OpenTelemetryContentMode` type lives in `Anthropic.Core`, so the file needs `using Anthropic.Core;` in addition to `using Anthropic;`. The spans go to any tracer provider that adds `com.anthropic.sdk.csharp*` with `AddSource`.